Jorge is the Azure administrator for a regional retailer. A colleague deploying Claude's add-in for Office tells him the organization has to approve sign-in and mail access, and asks him to do it. Jorge wants to know what he is approving and how often.

The Claude for Microsoft 365 Install plugin covers this step with one command:

```
/consent
```

It provides Azure admin consent URLs. The approval is a one-time tenant approval, given for the organization's tenant, and it covers two things: Entra SSO, which is single sign-on through Microsoft Entra, and Outlook Graph access. Jorge's colleague runs `/consent` to get the URLs, and Jorge uses them to grant the approval. Walking through Azure admin consent is one of the plugin's stated jobs, alongside generating the add-in manifest and writing per-user config.